**Worked example: turning an enterprise rollout into a deployment report**

An operator has connected an internal Model Context Protocol (MCP) server to Entra ID and wants to share what she learned with the MCP Authorization Interest Group (Auth IG). She sorts her notes into what the group takes and what it does not.

*Notes on fitting the spec to a real authorization server.* These form the core of a deployment experience report. The Auth IG gathers accounts of how implementers integrated the current MCP authorization spec, meaning OAuth 2.1, RFC 9728 Protected Resource Metadata, RFC 7591 Dynamic Client Registration, and Client ID Metadata Documents, and it wants to hear where the spec fell short.

*Notes on SSO, tenant isolation, and admin consent.* These belong under enterprise identity integration, which covers requirements and friction points when MCP servers connect to enterprise identity providers (IdPs) such as Entra ID, Okta, Ping, or Keycloak.

*Notes on how clients were registered.* Client identity and registration is its own in-scope topic. Operator experience with pre-registered clients, software statements, Client ID Metadata Documents, and Dynamic Client Registration is all welcome, so she explains which approach she chose and what she ran into.

*A click-by-click guide to the IdP's admin console.* She drops this. The group discusses patterns and does not take step-by-step setup instructions for individual IdP products.

*A statement from the vendor about a feature its product cannot implement.* She keeps this. Vendor-reported limits on what an authorization server or IdP can or cannot support count as deployment experience, even though product walk-throughs do not.